**How can I tell which tags our members are allowed to put on chats and sessions?**

Call List Project Tag Keys and check each key's `allow_on_chats_and_sessions` field. Members can add a tag to chats and sessions if that field is `true`. In the SDKs, it's `allowOnChatsAndSessions` in Java and PHP, and `AllowOnChatsAndSessions` in C# and Go.

The request takes an Enterprise Admin API key with the `read:project_tags` scope. To include chat and session tags in a usage or cost report from the Claude Platform Usage and Cost Analytics API (tag reporting is in beta, header `analytics-usage-cost-2026-08-24`), group or filter with `claude_apps` in place of `claude_project`, for example `tags[claude_apps][cost_code][]=CC-4410`.